**Q: Our Claude API traces show timings and token counts, which is nice, but I'd love to read what the model was actually asked and what it said so we can turn real runs into evals. Possible?**

Yes: switch the OpenTelemetry content mode to Full content, which the Anthropic SDK calls `content`. The content mode is the per-destination and per-SDK-client setting that decides whether prompts and responses go into spans. Full content gives the most visibility of the two modes. Spans then include model prompts and responses, and they keep everything from the default Metadata only mode, such as identifiers, timing, status, and token counts. It is the mode to choose for building evals from real traces, reading whole conversations, and working out why a run failed or was slow.